A game studio's internal reporting tool reads activity events from Claude's Compliance API without trouble. When the developer extends it to fetch chats and project files, the new calls return a 403 `permission_error`:

```text
Missing required scopes. Got: ['read:compliance_activities'] Needed one of: ['read:compliance_user_data', 'read:org_audit']
```

The key is valid but lacks the right scope, meaning a permission set when the key is created. Reading the chats, messages, files, artifacts, projects, sessions, organization users, user preferences and group-members endpoints requires `read:compliance_user_data`. The read-only audit scope `read:org_audit` also works. This key has neither, only the Activity Feed scope.

Scopes on a Compliance Access Key can't change after creation. The developer should create a new Compliance Access Key in claude.ai with `read:compliance_user_data` selected and use it for these calls.